"Australia's leading legal, property, and compliance search platform" is the phrase that one Claude marketplace listing uses for the service it makes reachable through Claude. That ranking is the listing's claim. The three areas named in the phrase are law, property and compliance, the country is Australia, and the plugin that provides the access is InfoTrack.